**Briefing: the Claude Managed Agents session at Code w/ Claude 2026**

One of the sessions at Code w/ Claude 2026 was titled "How to get to production faster with Claude Managed Agents." The listing for the session on claude.com offers a recording to watch.

*What the session covered.* There were two parts to the content. The first was the fundamentals of building a production-grade agent and deploying it at scale. The second was a look ahead: industry leaders spoke about the future of agentic infrastructure, meaning the supporting systems that agents run on.

*The problem it started from.* In describing the session, Anthropic said that building agents used to consume development cycles on four kinds of work:

1. secure infrastructure
2. state management
3. permissioning
4. reworking agent loops for every model upgrade

The fourth item was a recurring cost, since in Anthropic's account the loop that drives an agent had to be revisited each time the model was upgraded.

*The product it presented.* Claude Managed Agents is offered on the Claude Platform. Anthropic groups those four kinds of work into a single layer, and its description states that Managed Agents "now handles that layer for you." The session's title frames the benefit as a shorter path to production.